A quoting manager has a finished cost buildup on her desk and wants a quick way to tell whether the total is in a sensible range. What she needs is a comparable, a similar job the plant made earlier at a known price. The quote-build skill of the Claude for Manufacturing plugin calls this the fastest sanity check an estimator has, summed up as "we made something like this last year for $X." The skill searches for comparables in a set order. It looks first for the same part number, and after that for similar parts by material, process and size. Each one it finds is shown with what made it comparable and how the new job differs.